**`setMcpServers()` gave me `Blocked by enterprise policy (allowedMcpServers/deniedMcpServers)`. Is my server down?**

That message isn't a connection failure. In the TypeScript Agent SDK, this value in the `errors` field of `McpSetServersResult` means that policy refused the server, and the server won't be in `added`. There are two possible causes: an entry in `deniedMcpServers` matches your server, or an `allowedMcpServers` list is set and leaves your server out.

The fix depends on where the list lives. If it's in a settings file that your app loads through the `settingSources` option, edit that file yourself. A list in managed settings has to be changed by your administrators, so ask them.